Trying an MCP server's tools by hand, whatever transport it uses, can be done through a UI served at localhost:6274. With a streamable-HTTP server listening locally on port 3000, the steps are to choose "Streamable HTTP" in that UI, enter the address `http://localhost:3000/mcp`, and press Connect. Anthropic's `build-mcp-server` skill suggests this for testing its scaffold. The command that launches the interface is `npx @modelcontextprotocol/inspector`, which runs the MCP Inspector.